**How do I let staff download their own Claude chats?**

*One of our people wants a copy of her conversations. I'm an Owner, not the Primary Owner, and exporting the entire organization for one request seems excessive anyway. Is there a lighter option?*

There is, and your role is sufficient. Both Owners and Primary Owners of a Claude organization can let users export their own chats without anyone exporting the whole organization. In the "Data management" section, turn on "Allow members to export their own data." Your colleague can then run her own export from Settings > Privacy in Claude on the web or Claude Desktop. The full organization export stays limited to Primary Owners of Team and Enterprise plans.